**Test plan for a prototype Claude support chatbot (Python SDK and Streamlit)**

The quality of a support prompt is hard to judge until it is deployed in a test production setting and evaluated. Anthropic's customer support example therefore assembles a small application from the prompt, the Anthropic SDK and a Streamlit interface. These cases check that application's plumbing, using its configured model `claude-opus-5-6`.

| Case | Setup | Expected outcome |
|---|---|---|
| Stub quote | Call `get_quote(make, model, year, mileage, driver_age)` from `config.py` | Returns 100 (USD per month) after a simulated 1-second delay |
| Known tool | Call `handle_tool_use("get_quote", params)` | Returns `Quote generated: $100.00 per month` |
| Unknown tool | Pass any other tool name | Raises "An unexpected tool was used" |
| First API call fails | `messages.create` throws | `process_user_input` returns an error string |
| Follow-up API call fails | The call after the tool result throws | An error string is returned here as well |
| No text block | Response has no text and does not end in a tool call | Raises "An error occurred: Unexpected response type" |

The failure cases split into two kinds. API failures are caught in `generate_message`, which converts the exception to `{"error": str(e)}`. The caller, `process_user_input`, checks for that key after each of the two calls:

```python
if "error" in response_message:
    return f"An error occurred: {response_message['error']}"
```

Unknown tools and missing text are raised as exceptions, so those tests assert on an exception and not on a return value. The missing-text case comes from this lookup yielding `None`:

```python
text_block = next(
    (block for block in response_message.content if block.type == "text"), None
)
```

When a block is found, its `.text` becomes the reply.